A desktop management engineer already pushes a short list of approved tool servers to each workstation. A colleague now wants to add one more local tool from the web console, and the engineer assumes the two lists will merge.

They don't. An `allowedMcpServers` list in the JSON on the Enterprise Admin Console's **Claude Code** page replaces the `allowedMcpServers` list in the computer's managed settings. The colleague should therefore copy the computer's entries into the console JSON. In this situation he should not add a `serverUrl` entry of `*`, because it allows every remote MCP server.

The copied entries may need rewriting. Each local server has to be a `serverCommand` entry with its exact command and arguments. As soon as the list in the JSON contains one `serverCommand` entry, a `serverName` entry no longer matches a local server in Claude Code.